# Checklist: retuning effort after leaving Claude Opus 5.5 for Claude Fable 5.2

Effort is the Claude API setting that determines how much a model thinks and how much time and how many tokens a turn consumes. Work through these steps when an application moves to Claude Fable 5.2 from Claude Opus 5.5. They apply equally to a move from Claude Fable 5.1.

1. **Set aside the old value.** The levels keep the same rank order on every Claude model, yet the amount of thinking behind a given level can differ between models. Run your effort sweep, meaning your evals at each candidate level, again on Claude Fable 5.2.
2. **Take the baseline at `high`.** This is the default for Claude Fable 5.2 on the Claude API and the recommended place to begin. Let your own eval results justify any move up or down.
3. **Try `medium` next.** Going from `medium` to `high` lifted scores on most of the coding and knowledge-work evaluations that Anthropic tracks, at the price of more tokens and time. Wherever your evals hold at `medium`, step down.
4. **Expect less above `high`.** Most of the capability gain has arrived by `high`. Beyond it, improvements are uneven and depend on the task.
5. **Test prompt edits in fresh conversations.** Retuning often involves rewriting the system prompt, a tool description, or an agent's notes and rules. Apply those edits to new conversations only. A stored conversation that resumes after `system`, `tools`, or an earlier message has changed can fail the prefix check, and Claude Fable 5.2 answers a failed check with a 400 error.